Not every inference setting follows you when a self-hosted Claude Managed Agents server changes provider. Server-side fallback (`inference.model_fallback`) stays with `anthropic`. On `bedrock` you gain `inference.api`, `inference.list_models`, and `inference.model_id_prefix`, and on `vertex` you gain `inference.project_id`. Those two providers share `inference.region`, and they share `inference.model_id_overrides` with `foundry`. The choice among `anthropic`, `bedrock`, `vertex`, `foundry`, and `gateway` is made in `inference.provider`, whose environment variable is `CMA_INFERENCE__PROVIDER`. Left unset, it selects `anthropic`.